An administrator of a Claude Desktop third-party (3P) organization may want developers' terminal and VS Code sessions of Claude Code to use the organization's provider or gateway and to follow centrally chosen settings. Both happen once a developer signs in to the organization from Claude Code: requests to the model go to whatever the **Connection** page names, and the central settings take effect as managed settings that the developer's own settings files can't override. Developers who don't sign in aren't covered. The tool that holds those settings and that page is the Enterprise Admin Console.